**Q: I'm moving existing Messages API calls into Claude's Message Batches API. I figured batches only handle plain requests and no beta features. What do I have to strip out?**

Much less than you expect. The Message Batches API supports nearly everything the Messages API offers, and that includes most beta features. The exceptions are a short list of parameters:

- `stream`
- `speed`
- `fallbacks`
- `server_timeout_minutes`
- `max_tokens: 0`

For the last item, the unsupported part is the value zero; `max_tokens` itself is used normally in batch requests. Beyond these parameters, async tools are also unavailable in batches. Remove any of these from your requests before you submit them.